**Unknown values inside `async_tools`**

The `async_tools` object on a Claude Managed Agents (beta) session has a `type`, written `Type` in C# and Go. A session created with the feature turned on, so that the agent works while its tool calls run, reports `enabled`, as this Python line shows:

```python
print(session.id, session.async_tools.type)  # sesn_01... enabled
```

Code that reads the object should tolerate a `type` value that it doesn't recognize. The same holds for any field in the object that the code hasn't seen before: neither should make the client fail.